**Q: We have one shared constant, `top_p = 1`, used for Claude Sonnet 4.6 and Claude Opus 4.8. Sonnet is fine and Opus errors. Is there a value both accept?**

Yes, 0.99, provided you're on Claude API version `2023-06-01`. Claude 4.7 and later models, Opus 4.8 included, and Claude Mythos Preview accept only 0.99 for `top_p`. On the 4.7 and later models a value of 1 is answered with a 400 error, even though the field's description says 0.99 or more is allowed.

Claude Sonnet 4.6 is looser, as are Opus 4.6, Opus 4.5 and Haiku 4.5: they take 0–1 without thinking and 0.95–1 with thinking, and 0.99 falls inside both ranges. Don't send `temperature` alongside it, because that pair is rejected. On version `2026-10-21`, drop `top_p` completely.